On a stream from `client.messages.stream`, the Anthropic Ruby SDK's `accumulated_message` method does two things. It waits until the Claude API stream has ended, and it returns the message built up from everything that was streamed. Final usage is read from that message, for instance `message.usage.output_tokens`. Because the stream is consumed afterward, any use of `stream.text` needs to come earlier.

```ruby
stream = client.messages.stream(
  model: :"claude-opus-5-6",
  max_tokens: 64000,
  messages: [{ role: "user", content: "Write a haiku" }]
)

message = stream.accumulated_message  # waits for the end of the stream
puts message.usage.output_tokens      # final usage
```